Aisha maintains the offboarding automation at a publishing house. Two group deletions failed overnight, both logged simply as "400", and her handler treated them as the same problem. She suspects they may have been different.

They can be. The Claude API's Delete RBAC Group endpoint, `DELETE /v1/organizations/rbac_groups/{rbac_group_id}`, has two specific error codes that share HTTP status 400:

- `rbac_group_grants_owner_access`
- `rbac_group_owner_access_unconfirmed`

The status alone cannot separate them, so the handler has to read `error.details.error_code` in the response body, which is where the code appears. Aisha adds a case for each value and logs the code with the group's ID. She also keeps a default case, because the endpoint can return the general HTTP errors of the Claude API as well. Her company is a Claude Enterprise organization, the only kind that can use the RBAC Groups API.